Avoiding a beta dependency is a valid reason to skip the SDK tool runner when building a custom-tool agent on the Claude Messages API, since the runner is in beta. So is a program whose flow doesn't map onto intervening once per turn, such as one that handles unrelated jobs partway through the tool loop. Either case points to a manual agentic loop, where your own code drives every request and tool execution.